# Decision guide: is Get Per-User Token Usage the right report?

Get Per-User Token Usage is the Claude API endpoint `GET https://api.anthropic.com/v1/organizations/analytics/user_usage_report`. It ranks users by token consumption. The questions below settle whether it fits a task.

**Is the integration new?** Then build on `GET /v1/organizations/analytics/usage` in the Usage and Cost Analytics API. The per-user endpoint belongs to the legacy Claude Enterprise usage and cost reports.

**Does the caller qualify?** Two conditions apply: the organization is on a Claude Enterprise plan, and the API key has the `read:analytics` scope. The key goes in the request as `Authorization: Bearer $ANTHROPIC_API_KEY`.

**Is the question about individual people?** The report suits that need, since every row has an `actor` object of type `"user_actor"`. In the example response, the actor carries a `user_id` such as `user_01AbCdEfGhIjKlMnOpQrSt`, a `name`, an `email_address` and a true-or-false `deleted` field.

**Is the question about all usage?** Usage with no user account, such as Code Review usage, is left out. To see all usage by product, call `GET /v1/organizations/analytics/usage_report` with `group_by[]=product`.

**Is the question about Slack?** Coverage of Claude Tag (Claude in Slack) is partial. Claude Tag usage in Slack channels is excluded, and one-to-one direct messages count only for members who have connected a Claude account. Three row fields describe Claude Tag usage, and each needs its name in `group_by[]` to be populated:

| Field | Example value |
|---|---|
| `claude_tag_category` | `dm` |
| `claude_tag_user_id` | `U0123ABCDEF` (Slack user ID, not a claude.ai user ID) |
| `slack_channel_id` | `C0123ABCDEF` |